**Reference: which Claude models do what at Rocket Money**

Rocket Money uses Claude in two places for Rowan, its text-message financial agent: running the product and writing the product's code.

**Running Rowan.** The production system operates on Claude through Amazon Bedrock. Instead of one large agent loaded with tools, it divides work among subagents that each have a single responsibility.

| Model | Role in Rowan |
|---|---|
| Haiku 4.5 | Classifier that reads each incoming request and routes it to a subagent |
| Sonnet 5 | Runs most of the subagents |
| Opus 5 | Handles financial tasks that need deeper reasoning, and runs automated analysis over traces of production data |

Two further jobs complete the flow. A final subagent formats every response so that Rowan's voice stays consistent. After Rowan takes an action, Claude also classifies whether it really completed, such as whether a cancellation went through, and surfaces why when it has not, leaving a person to decide what happens next.

**Building Rowan.** The code is written with Claude Code, mainly with Opus and with Fable in the mix as well. The group numbers about 23 people, 10 of them engineers, and its pace lets it own and improve many specialized subagents at once. Monthly code commits rose from 11 in December 2025 to 128 in July 2026, an 11x increase over seven months. A wider set of contributors accounts for much of that rise: Rowan's product manager first committed code on March 24 and ranked ninth of 76 PR authors across the whole Rocket Money repository within three months.